**Q: Quick one. What effort level does Claude Sonnet 5.6 use if the Messages API request doesn't specify one? Still `high`, right?**

No, it's `medium`. The `high` default belongs to Claude Sonnet 5.5, Claude Sonnet 5 and Claude Sonnet 4.6. When you change the model ID from one of those to `claude-sonnet-5-6`, any request that leaves effort unset drops to `medium`. The request still succeeds, so no error tells you that the level changed.

You have two options. To keep running at the level you had before, set effort to `high` explicitly in each request. Otherwise, test several effort levels on your own workload and then set the one that suits it.